Priya, a data engineer, has finished a validation script and now wonders where to tell Claude Code to run it and in what format.

Claude Code hooks, which are shell commands that run automatically on session events, are configured in settings files as JSON. A top-level `"hooks"` object is keyed by event name. Each event holds an array of entries, and an entry has a `"matcher"` that filters which tools trigger the hook plus an inner `"hooks"` array listing the commands to run. Anthropic's December 11, 2025 hooks article gives this example:

```json
{
  "hooks": {
    "PreToolUse": [
      {
        "matcher": "Write",
        "hooks": [
          {
            "type": "command",
            "command": "/path/to/validate-file-path.sh"
          }
        ]
      }
    ]
  }
}
```

Here the event is `PreToolUse`, the matcher limits it to the Write tool, and the inner item has `"type": "command"` with the script's path. Priya swaps in her own path.